**Worked example: tidying a set of Canva designs from Claude**

Suppose a community theatre volunteer has many Canva designs for a spring production and wants to review them, gather them in one place and leave a note on one poster. She has added the Canva connector from the Claude marketplace. Its listing states that users can browse, summarize, autofill and generate new Canva designs directly from Claude, and it presents the connector as turning Canva into "an AI-powered design agent" inside the user's AI workflow. Her task begins with browsing and summarizing. A tool, here, is a named operation that the connector makes available to Claude.

*Reviewing.* The finding and reading tools are `search-designs`, `get-design`, `get-design-pages`, `get-design-content`, `search` and `fetch`. Judging by the names, `search-designs` fits her request to find the spring designs, while `get-design-pages` and `get-design-content` fit a request to see what a given design holds.

*Gathering.* The connector has three folder tools. `create-folder` matches her wish for a new folder, `move-item-to-folder` matches placing each design in it, and `list-folder-items` matches checking what the folder contains afterward.

*Leaving a note.* One tool is named for commenting, `add-comment-thread-to-design`. It corresponds to her note on the poster.

Her whole task draws on three of the connector's tool groups: six tools for finding and reading, three for folders and one for comments.